Auto-continue for Code sessions became on by default in Claude Desktop v1.32352.0, released on 2026-08-17. The feature applied after the 5-hour usage limit was reached: sessions left open resumed when the limit reset. To turn it off for their account, a user unchecked "Auto-continue when limits reset" in the limit banner.